**Q: I'm new to administering Claude Code and nervous about pushing a bad config to everyone. How should I try it out first?**

A: Test it locally before you deploy it to your organization. The README for the settings examples in the anthropics/claude-code GitHub repository recommends doing this by applying the configuration to one of three files:

- `managed-settings.json`
- `settings.json`
- `settings.local.json`

Bear in mind that certain properties, such as `allowManagedPermissionRulesOnly`, only take effect if specified in enterprise settings. If your configuration is built from the repository's example files, note the README's warning that they are community-maintained snippets that may be unsupported or incorrect.